A finance student is valuing two companies for a class project, a long-established packaging maker and a fast-growing software firm. He wonders whether the same ratio should be used to compare each with its peers.

According to the Task 3 valuation workflow of the initiating-coverage skill, in Anthropic's anthropics/financial-services repository, the choice depends on the company's stage. Its comparables quality checks treat EV/EBITDA as the appropriate multiple for mature companies and EV/Revenue as the appropriate one for high-growth companies. EV is enterprise value, and EBITDA is earnings before interest, taxes, depreciation and amortization. Following that check, the student would compare the packaging maker on EV/EBITDA and the software firm on EV/Revenue. The workflow's own example shows the mechanics: $550M of EBITDA at a peer median of 13.8x implies an enterprise value of $7,590M.